`/regulatory-legal:cold-start-interview` is the first run of the regulatory-legal plugin in Anthropic's claude-for-legal repository. It asks which regulators the user watches, connects the user's policy document folder and learns what "material" means to that user. From those answers it builds a watchlist and indexes the policy library. It is invoked as:

```
/regulatory-legal:cold-start-interview
```